After round 2 on a Claude-powered genealogy research helper, the `v2/traces/` folder holds a transcript for each eval case, and the developer is about to pass the folder path to the subagent that proposes fixes. That would expose held-out cases, since the runner writes traces for test cases as well as train cases.

Eval hill-climbing gives this analyzer subagent only the previous round's exact `vN/traces/<id>_rep<k>.json` paths whose `<id>` appears in `_state.json.train_ids`. Copying those files to a scratch directory also works, as in this Python:

```python
import glob, json, os, shutil

train_ids = json.load(open("_state.json"))["train_ids"]
os.makedirs("scratch", exist_ok=True)
for case_id in train_ids:
    for path in glob.glob(f"v2/traces/{case_id}_rep*.json"):
        shutil.copy(path, "scratch/")
```

With either approach, the analyzer is also told to read nothing else under `traces/`.